Beatriz volunteers as maintainer of a small open-source calendar library. After a dependency upgrade, the test suite is broken in ways she doesn't understand. She tried writing step-by-step instructions for Claude Code and stalled at step two, although she knows precisely what she wants at the end: a passing suite.

Setting a goal in Claude Code is the right choice when a person can describe "done" better than the steps that lead there. The `/goal` command takes a completion condition, and Claude keeps working across turns until a fast evaluator confirms the condition holds. Beatriz writes the outcome and leaves the route to Claude:

```
/goal all tests in src/calendar pass
```

The evaluator only reads the transcript, so her condition must be checkable from output Claude produces, as a test run's results are. Running `/goal clear` cancels the goal.